**Q: How many voice attributes and messaging pillars should a brand document have, according to brand-review?**

The Brand Voice Documentation Framework in the `brand-review` skill, part of Anthropic's Marketing plugin, calls for 3-5 of each. Voice attributes define how the brand communicates. Every attribute should be defined in three ways: what it means in practice, what it does not mean (included to prevent misinterpretation) and an example. Core messaging pillars are the key themes the brand consistently communicates. For these, the framework asks the document to set out the hierarchy of the messages and to show how each pillar connects to audience needs.